**A pending amount after a failed Claude Duet purchase**

Seeing a pending amount on a card or bank account after an order fell through doesn't mean that the final charge was made, because that charge completes only when the merchant completes the purchase. Approving a purchase in Claude Duet (the US research preview for Pro and Max plans) can lead Link, Stripe's wallet, to put a temporary authorization on the chosen payment method. An authorization that stays pending after a failed purchase is a matter for Link Support.